**I assume the health view for a Claude connector only gives one overall error rate, so I'd still have to guess which tool is broken. Right?**

No, it goes further than that. Anthropic's observability dashboard for connectors published in Claude's directory, announced in public beta on June 8, 2026, shows a health score, error rates and latency at a glance. It also provides per-tool error breakdowns, which are there to pinpoint what is failing. If a connector exposes several tools and its error rate looks high, the owner can open the breakdown to see which tool the errors come from. The summary figures signal that something is wrong or slow, and the per-tool view narrows down where the errors are.